A volunteer at a food bank, Nkechi maintains the shift-scheduling app in a GitHub repository that she has connected to Railway. She needs a fresh project for a second location, a deployment of the code, and a switch that turns a new reminder feature on or off.

With the Railway connector from the Claude marketplace, Claude can take those actions as well as read information. It can create new projects, deploy services from her connected GitHub repositories, redeploy services, and manage feature flags, which are the on-and-off switches she has in mind. The connector's tool list includes `create-project`, `create-deployment`, `redeploy` and `set-feature-flag`. Nkechi can ask Claude to create the project and deploy the scheduling service from her repository, then request a redeploy later. The GitHub deployments apply to repositories that she has connected.